**Ten minutes as a placeholder interval in the On-Call Kit**

Every 10 minutes, written `{{10 min}}`, is the interval that appears in one of the On-Call Kit's paste-ready templates, and the braces signal that a team should substitute its own value. On each tick of that schedule, Claude is asked to run the weather skill, one of the markdown instruction files kept in the repo. The template that sets this up is the weather report routine, routine 6 in `templates/routines.md` of the GitHub repository anthropics/oncall-kit.